# Link or embed? Returning a resource from an MCP server

A Model Context Protocol (MCP) server that follows schema version 2026-07-28 has two ways to put a resource, such as a file identified by a URI, into a prompt or a tool call result. The choice depends on whether the contents must travel with the message.

**Choose `EmbeddedResource` when the contents belong in the message.** This block has `type: "resource"` and a required `resource` field, which is either a `TextResourceContents` or a `BlobResourceContents` object. `annotations` and `_meta` are optional. The server supplies the contents, but the client decides how best to render them for the LLM, the user or both.

**Choose `ResourceLink` when a reference is enough.** This block has `type: "resource_link"` and points to a resource that the server is capable of reading. It has no field for contents. It only identifies the resource by URI and describes it with metadata.

| Question | `EmbeddedResource` | `ResourceLink` |
|---|---|---|
| Value of `type` | `"resource"` | `"resource_link"` |
| Includes the contents | Yes | No |
| Allowed in a prompt or tool call result | Yes | Yes |

Two details matter once the link is chosen. First, the optional `size` field gives the length of the raw content in bytes, counted before base64 encoding or any tokenization. A server that knows the size can include it so that Hosts can show file sizes and estimate context window usage. Second, a link that a tool returns is not guaranteed to appear in the results of a `resources/list` request, so a client should not depend on finding it there.